**Q: What's the minimum request to start a Claude Managed Agents session on Amazon Bedrock?**

Send `POST /anthropic/v1/sessions`, the Create Session endpoint of the beta API for Claude Managed Agents on Amazon Bedrock. Two body fields are required: `agent`, which identifies the agent to run, and `environment_id`, the ARN of the sandbox where the session's built-in tools run.

```json
{
  "agent": "<agent ID>",
  "environment_id": "<sandbox ARN>"
}
```

The headers `anthropic-version` and `anthropic-beta` are both optional. Optional body fields include `budget` (a spend ceiling), `execution_identity` (the IAM role the session runs as) and `initial_events` (user messages sent at creation). If you sign in as an IAM role, add `execution_identity` too, because a request that names no role can fail with a 400 error.